# Archiving an MCP tunnel certificate in the Claude Admin API

An MCP tunnel carries Model Context Protocol (MCP) traffic, and each tunnel has a set of certificates that Anthropic trusts for it. Archiving is the operation that takes one certificate out of that set. In the Claude Admin API, the operation is named Archive Tunnel Certificate:

```
POST /v1/organizations/tunnels/{tunnel_id}/certificates/{certificate_id}/archive
```

This is a beta endpoint, and it is deprecated: `/v1/tunnels` on the Claude API supersedes it, and new integrations belong there.

## Identifying the certificate

Two path parameters, both strings, select the target. `tunnel_id` is the ID of the Tunnel, and `certificate_id` is the ID of the Tunnel Certificate. The request also accepts two headers, `anthropic-version`, which is an optional string, and `anthropic-beta`.

## What archiving changes

Trust changes, and the record stays. After the call, Anthropic no longer counts the certificate among those it trusts for that tunnel, but the certificate record is retained. Archiving should therefore not be read as deletion.

## The last certificate

Nothing in the endpoint stops a caller from archiving the only certificate that a tunnel has left. The request is permitted, and its consequence is that the tunnel rejects MCP traffic until a new certificate is added. Consider a tunnel with two non-archived certificates. Archiving the first leaves one certificate in the trusted set. Archiving the second is also allowed, and from that point the tunnel turns MCP traffic away until someone adds another certificate. A successful response from the endpoint is thus no evidence that the tunnel can still serve MCP traffic.